Claude Managed Agents for Amazon Bedrock is a service that lets teams build and run agents able to work for hours at a time. AWS operates the service, and AWS also processes the data. Anthropic announced it at AWS re:Invent, where it was described as being in public preview, as one of two new ways to build with Claude on AWS.